# Machine-readable results from `claude plugin` commands

Claude Code's `claude plugin` subcommands manage plugins from a shell or script, outside a session. Several of them accept `--json`, which replaces the human-readable message with a single JSON object on the final line of stdout. A script should parse that line alone. During `claude plugin install`, Claude Code prints any command that the marketplace declares ahead of the result, so the full output may not be valid JSON.

The install result always has three fields. `command` names the subcommand that ran, such as `install`. `outcome` is either `ok` or `failed`. `message` describes the result for a human reader. Fields such as `pluginId`, `scope` and `failureCode` are conditional and show up only when they apply.

When a plugin has a `command` source, meaning its marketplace entry runs a command to install it, two more fields report on that run in Claude Code v2.1.330 or later. `commandPrinted` is `true` if the install succeeded and the command wrote to stderr. `commandFailed` is `true` if the command exited with an error, was killed by a signal, or timed out.

`plugin uninstall`, `plugin update`, `plugin enable` and `plugin disable` print the same object, each with its own fields. The marketplace subcommands `add`, `remove` and `update` also print `command`, `outcome` and `message`, with `command` set to `marketplace-add`, `marketplace-remove` or `marketplace-update`. They add `marketplace` (the one acted on) and `failureCode` (for example `invalid_source`) where relevant.

Two situations can leave a script with nothing to parse. A usage error, such as an invalid `--scope`, prints no result line, sends the reason to stderr and exits `1`. Also, `marketplace add` and `marketplace remove` can omit the line when the argument is the reserved name `anthropic-plugin-directory`, so the exit code is what to check for that name.